**Q: I tried writing a Claude Code permission rule that limits WebSearch to one domain, with the domain in parentheses after the tool name. What's the right syntax?**

There isn't one. Permission rules for Claude Code's WebSearch tool take no specifier, the parenthesized part that narrows some rules, as in `Agent(web-fetch)`. The only form is the bare name `WebSearch`, placed in `allow` or `deny`. For example, this settings file denies the tool:

```json
{
  "permissions": {
    "deny": ["WebSearch"]
  }
}
```

To allow it, put the same bare entry under `allow`. Scoping by host happens inside the call instead, where Claude can pass `allowed_domains` or `blocked_domains`, but not both at once.